# Troubleshooting: `unstable_v2_*` imports are missing after a TypeScript Agent SDK upgrade

**Symptom.** A TypeScript project worked on `@anthropic-ai/claude-agent-sdk` 0.2.x. After an upgrade, it can no longer import the functions that created its sessions.

**Cause.** The project depends on the V2 session API, an experimental interface that is no longer supported. TypeScript Agent SDK 0.3.142 removed these five names:

- `unstable_v2_createSession`
- `unstable_v2_resumeSession`
- `unstable_v2_prompt`
- the `SDKSession` type
- the `SDKSessionOptions` type

Searching for an earlier 0.3 release that still has them will not help. The package version went from 0.2.x straight to 0.3.142, so the end of the 0.2 line and the removal release are one boundary. The V2 reference material remains only for people who maintain code on 0.2.x or earlier.

**Fix 1: migrate.** Move the code to the `query()` API and the session options that it accepts. A conversation with several turns is expressed by passing an `AsyncIterable<SDKUserMessage>`, which is an asynchronous sequence of user messages. A saved session is continued with `options.resume`.

**Fix 2: return to the last compatible line.** If the code has to keep running unchanged, pin the major and minor version:

```bash
npm install @anthropic-ai/claude-agent-sdk@0.2
```

This restores the V2 names, because 0.2.x is the last version that includes the interface. It does not make V2 a supported API again.

**Is a separate Claude Code install part of the fix?** Usually not. The SDK package bundles a native Claude Code binary for your platform as an optional dependency, so most installs work without installing Claude Code separately. Some installs are exceptions and do need one; the install note in the Agent SDK quickstart identifies them.